A theater company's staff console has a dropdown offering all five Claude Enterprise (claude.ai) organization roles: `user`, `managed`, `owner`, `membership_admin` and `primary_owner`. Picking any of the last three produces an error, and so does editing the general manager, who is an `owner`.

The developer built the menu from the values that reads return, but writes accept fewer. The Admin API's `POST /v1/organizations/users/{user_id}` sets a role only to `user` (a standard member) or `managed` (permissions come from custom roles attached to the member's groups). Assigning an administrative role returns 400. Changing someone who already holds `owner`, `membership_admin` or `primary_owner` also returns 400.

Trim the dropdown to `user` and `managed`, and disable it for administrators. Administrative roles are handled in claude.ai organization settings, so the console can point people there.